**I like QuickDesign's TikTok caption look but want my own font and highlight color. My understanding is that I can pick the preset and change only those bits. Correct?**

Yes. In the QuickDesign CLI, the basic subtitle command takes an input video and an output path:

```bash
quickdesign video subtitle ./final.mp4 -o ./final-subbed.mp4 --wait
```

Adding `--style <preset>` selects a baseline style, and any explicit flag overrides one field of that baseline. The quickdesign skill in anthropics/claude-plugins-community gives this example, which starts from the `tiktok` preset and replaces the font, the highlight color and the number of words on each line:

```bash
quickdesign video subtitle ./final.mp4 \
  --style tiktok \
  --font Poppins \
  --highlight-color cyan \
  --words-per-line 2 \
  -o ./final-custom.mp4 --wait
```